To find out which agents a coordinator may spawn as session threads, a user of the Anthropic Terraform provider can read a list returned by the `anthropic_beta_agents` data source. Every agent in that list has been resolved to a specific version. The list is a read-only Attributes List called `agents`, and it is the only attribute of the coordinator block. Its full path is:

```text
items.multiagent.coordinator.agents
```

The parent attribute, `items.multiagent`, is null when the agent is single-threaded.